**`unstable_v2_prompt()`**

`unstable_v2_prompt()` is the one-shot call in the V2 API of the Claude Agent SDK. In TypeScript it takes the prompt string as its first argument and an options object as its second, and it returns the result directly when awaited. The call below asks `'Question?'` with the model set to `'sonnet'` and stores the outcome in `result`:

```typescript
const result = await unstable_v2_prompt('Question?', { model: 'sonnet' });
```